**Finding out why a Claude payment failed**

A person whose card was refused while paying for Claude usually wants the exact cause. The place to ask is the bank that issued the card. Banks do not pass detailed decline reasons along to Anthropic, so Anthropic can point to common contributing factors but does not have the specifics of an individual decline. Reaching out to the issuing bank directly may turn up extra information that helps get the payment through.